**Question from an admin:** We're moving people to the unified Claude experience, and a few have the new version of projects. Do attachments stay under file checks?

**Answer:** Chats do, while the new projects may not. File checks (beta, Claude Enterprise) send upload details to your AI security server for files that a member attaches in a chat, including a chat in the unified Claude experience, or in a project. That holds in Claude Desktop and the mobile apps as well. There are two caveats for your rollout. The new version of projects isn't checked, or isn't always checked. A plain text or code file that the app reads itself is also an exception, and the unified Claude experience usually handles such files that way.